**Do I have to contact Anthropic to find out what my Claude API rate limits are?**

No, you can look them up yourself. The Developer Console, Anthropic's web interface for the Claude API, has had a Rate Limits tab since June 27, 2024, and it shows your current API rate limits. The address is https://console.anthropic.com/settings/limits. Don't confuse it with the Usage and Cost tabs, which launched the same day. Those show usage and billing by dollar amount, token count, and API key, while the Rate Limits tab is the one that lists the limits themselves.